**In the Go SDK for Claude Managed Agents I call `Sessions.New` and `Vaults.New`. Why is there no `Sessions.Resources.New`?**

Session resources break that naming pattern. The Go method is `client.Beta.Sessions.Resources.Add`. Python and TypeScript do the same thing: where most Managed Agents (beta) resources have `create`, session resources have `add`, and no `create` exists for them.

```
Go:                 client.Beta.Sessions.Resources.Add
Python/TypeScript:  client.beta.sessions.resources.add
```

The remaining Go methods on `Sessions.Resources` have the usual names: `Get`, `Update`, `List` and `Delete`. In Python and TypeScript those are `retrieve`, `update`, `list` and `delete`. Session resources have no `archive`, so `delete` is how you remove one.